**I know `ant messages create` exists, but I've forgotten what its options are called. Can I check without leaving the shell?**

Add `--help` to the end of the command. Any subcommand of the Anthropic CLI (`ant`) will show its own flags that way:

```sh
ant messages create --help
```

The same trick works for beta resources, for example `ant beta:agents retrieve --help`. If the thing you've forgotten is the resource name itself, go up a level. Running `ant --help` lists the Claude API resources that the CLI exposes:

```sh
ant --help
```

A practical order is to find the resource in that top-level list first, then ask the specific subcommand for its flags.